**Q: Is there a set layout for research saved to the knowledge base?**

The customer-research skill in Anthropic's customer-support plugin supplies this template for team knowledge base entries:

```
## [Question/Topic]

**Last Verified:** [date]
**Confidence:** [level]

### Answer
[Clear, direct answer]

### Details
[Supporting detail, context, and nuance]

### Sources
[Where this information came from]

### Related Questions
[Other questions this might help answer]

### Review Notes
[When to re-verify, what might change this answer]
```

The question or topic serves as the heading, followed by two fields for the Last Verified date and the Confidence level. Five sections come after: Answer, Details, Sources, Related Questions and Review Notes. The final one records when the entry should be re-verified and what might change the answer.